A print shop's order-tracking agent posts proofs-ready notices to Slack. Writing the code that swaps in renewed tokens, the developer pasted the builder chain from the first-time setup and is unsure whether those same types apply.

The update takes its own classes. For MCP OAuth credentials kept in a Claude Managed Agents vault (a container of MCP server credentials), the Anthropic Java SDK's beta API has one pair of parameter classes per operation. Creating uses `BetaManagedAgentsMcpOAuthCreateParams` for `auth`, with `BetaManagedAgentsMcpOAuthRefreshParams` nested in `refresh`. Updating uses `BetaManagedAgentsMcpOAuthUpdateParams`, with `BetaManagedAgentsMcpOAuthRefreshUpdateParams` nested in `refresh`.

```java
// For CredentialUpdateParams.builder().auth(...)
var auth = BetaManagedAgentsMcpOAuthUpdateParams.builder()
    .accessToken("xoxp-new-...")
    .expiresAt(OffsetDateTime.parse("2026-05-15T00:00:00Z"))
    .refresh(BetaManagedAgentsMcpOAuthRefreshUpdateParams.builder()
        .refreshToken("xoxe-1-new-...")
        .build())
    .build();
```

Both names in the update pair contain `Update`, which makes a leftover create-side class easy to spot in the print shop's rotation code.